**What the search can and cannot reach**

Felix, a development associate at a youth orchestra, hopes Claude can show him a foundation's internal notes on why last year's proposal was declined. A colleague told him Claude can now look up funders.

The colleague meant the Candid connector, a beta integration for all paid Claude plans, and it won't surface internal notes. The connector accesses publicly available nonprofit information only. Felix can use it for the foundation's Candid profile link, its mission focus, and its transparency seal, the level that shows how comprehensive its information is.

Two further rules govern what flows the other way. No personal user data is shared with Candid, and the search queries are used only to retrieve relevant results.